# Pre-launch checklist for Claude's progress updates

Progress updates are short notes that Claude writes between tool calls, and an app can show them as a status line. Confirm these four points before planning a release around them.

**1. The product is the Messages API.** The switch is `thinking.display` set to `"updates"`, and only the Messages API has it. Managed Agents offers no equivalent setting, because an agent there has no `thinking` field. A Managed Agents project tracks progress through session events instead.

**2. The model is supported.** Nine model IDs qualify: `claude-opus-5-6`, `claude-opus-5-5`, `claude-sonnet-5-6`, `claude-sonnet-5-5`, `claude-fable-5-2`, `claude-fable-5-1`, `claude-fable-5`, `claude-mythos-5-2` and `claude-mythos-5-1`.

**3. The platform is covered, and the beta is sent.** The status is beta on every platform that offers the feature:

- Claude API
- Amazon Bedrock
- Amazon Bedrock (bedrock-runtime)
- Claude Platform on AWS
- Claude Models on Google Cloud (Anthropic managed)
- Claude Models on Google Cloud (Google managed)
- Microsoft Foundry

Each request needs the `thinking-display-updates-2026-08-18` beta. Amazon Bedrock (bedrock-runtime) takes it in the request body, as an entry in the `anthropic_beta` array:

```json
"anthropic_beta": ["thinking-display-updates-2026-08-18"]
```

**4. The retention terms are understood.** Progress updates are eligible for zero data retention (ZDR). The eligibility comes with an exception, since restrictions apply to Covered Models.